**Our `.gitignore` drops generated files. Is `claude-lock.json` from `ant apply` safe to ignore? We tweak our Claude Managed Agents prompts weekly.**

Take it out of the ignore list. `ant apply`, the `ant` CLI command that syncs agent and environment files to Claude Managed Agents, handles both creation and updates. On the first run it asks, then creates the resources. After each weekly edit you run the same command again to update them:

```sh
ant apply agents/<name>.md environments/<name>.yaml
```

That update path depends on `claude-lock.json`, which holds the IDs of the resources. When the lockfile is missing, the next `ant apply` creates duplicates. Keep it beside the definition files, and in a repo commit both the files and the lockfile.